If your Claude Enterprise organization defines more than 20 reporting categories for claude.ai projects, a default request won't return them all in one response, because 20 is the cap unless you ask for more. Each category arrives in `data` as an object like this:

```json
{
  "type": "project_tag_key",
  "id": "tkey_011CApj74oBi3YEPAowfXi4W",
  "key": "cost_code",
  "allow_any_value": false,
  "created_at": "2026-11-06T18:02:00Z",
  "archived_at": null
}
```

The response also has a `next_page` field, which can be `null`. This is the shape of List Project Tag Keys, part of the project tags beta.